**Timing cache-breaking changes at the compaction boundary**

The compaction boundary, meaning the first request after the first compaction, was the cheaper place for cache-breaking changes in Anthropic's August 2026 triage-agent test on Claude Sonnet 5 with the 5-minute prompt cache. Sessions started at low effort, then switched to default effort and added one tool. Made together at the boundary, the changes gave $0.75 USD per session; made mid-session at requests 12 and 17, $0.95 USD. A no-change arm at default effort throughout cost $0.81 USD. Each arm had five sessions.